**Where does a PDF's `file_id` come from?**

A `document` block with `"type": "file"` needs an identifier, and that value is the `id` attribute of the object returned when the PDF is uploaded to the Files API. In Python, the upload passes a name, an open binary handle and `"application/pdf"` as one tuple to `client.files.upload`:

```python
import anthropic

client = anthropic.Anthropic()
with open("/path/to/document.pdf", "rb") as f:
    uploaded = client.files.upload(file=("document.pdf", f, "application/pdf"))

document_block = {
    "type": "document",
    "source": {"type": "file", "file_id": uploaded.id},
}
```

On Microsoft Foundry this requires a Hosted on Anthropic deployment, and base64-only platforms (Amazon Bedrock, Google-managed Google Cloud) do not take it.